Cleanup code that tries to stop a list of threads in a Claude Managed Agents (beta) multiagent session will see different outcomes for threads that are no longer running. For a thread that finished its turn or reached its budget, and is idle with `end_turn` or `budget_reached`, nothing happens. For a thread that has been terminated, the request fails with a 400. Both results come from the `user.interrupt` event, so the code should leave terminated threads out when it fills in `session_thread_id`.